**Q: In srt, a permitted hostname that resolves to my own machine's LAN address should be blocked just like one resolving to 127.0.0.1. Is that how it works?**

Yes. The resolved-address check in Anthropic Sandbox Runtime (srt), which screens the addresses an allowed hostname resolves to before the proxy dials it, denies every address currently assigned to one of the host's own network interfaces. The reason is that a service bound to `0.0.0.0` answers on the LAN or global address exactly as it does on loopback.

Two configured sources add to the denied set as well. Every IP literal in `network.deniedDomains` is denied, honouring its `:port` suffix if it has one, and so is anything listed in `network.deniedResolvedAddresses`.